**One cheap step that protects every later cost comparison**

Every model and effort comparison in a Claude cost search inherits whatever is wrong with the prompt and request it uses. Stale instructions and legacy parameters corrupt those results. A single inexpensive pass at the start prevents this, and it has two parts: verify the request parameters against the API as it currently stands, and review the prompt with the `prompt-audit` procedure. Numbers worth keeping are collected only afterwards.